**Q: My understanding is that Trustfull is only for screening new sign-ups. Correct?**

That is too narrow. Account creation is one of five areas named in Trustfull's listing on the Claude marketplace. According to that listing, fraud teams use Trustfull's intelligence across account creation, account takeover, payments, merchant risk and ongoing investigations. The platform's intelligence comes from signals tied to phone numbers, email addresses and IP addresses, and Trustfull describes it as serving both the detection of fraud and its investigation. So beyond the moment a new account is opened, the listing also covers takeovers of accounts, payments, risk tied to merchants and investigations that are already under way.